Partial output from a refused Claude response gets reused as an assistant turn placed after the original messages, and it travels with the refusal's credit token. Before that, `tool_use` blocks are filtered out, and trailing whitespace is trimmed from the final remaining block when it is a text block. In Python recovery code for the fallback credit beta (`fallback-credit-2026-07-01`), this is the continuation attempt:

```python
blocks = [block for block in response.content if block.type != "tool_use"]
if blocks and blocks[-1].type == "text":
    blocks[-1] = blocks[-1].model_copy(update={"text": blocks[-1].text.rstrip()})
retry_messages = [*messages, {"role": "assistant", "content": blocks}]
```